**From mock to live: the sequence for a delivery agent in launch-your-agent**

Anthropic's launch-your-agent skill for Claude Code builds agents on Claude Managed Agents in versions, beginning with v0. For an agent whose purpose is to deliver a message on a schedule, the skill's interview guide sets out the following stages.

**During the interview.** The "credential test" checks whether each key or token is on hand at that moment. Where one is missing, v0 proceeds without it by using public web content, pasted samples or a mocked connector, with endpoint schemas taken from `mock-connectors.md`. The cron line and timezone are copied verbatim into the build sheet that records the configuration, and the founder hears about the 1–3am DST (daylight saving time) window only after choosing a time in it.

**In v0.** The deliverable is the message itself: the exact Slack message, email or ticket text, or a schema-true payload, saved as an output file that can be pasted or sent by hand. With a mock, the agent writes those payloads to an outbox or calls a stubbed custom tool. A draft that belongs inside another system, such as a PR, ticket, email draft or CRM note, uses either an MCP write tool gated `always_ask` (it asks before acting) or draft-text-only output. If a human must review the result before it goes anywhere, the agent stays draft-only and the review happens in the founder's own interface.

**Before scheduling.** All work runs as ad-hoc sessions first. The scheduled deployment is created last, once a session has passed the rubric, the set of checks that defines a good result.

**In v1.** The credentialed connector, backed by a vault, replaces the mock in a one-step swap. The mock has already shaped the agent's behaviour and the content and format are proven, so this version adds only the sending.